**Generating a five-slide deck from Python**

Getting a five-slide deck on renewable energy from the Claude API takes one Messages API request with five arguments. The user message describes the deck, `model` and `max_tokens` are `claude-opus-5-6` and 16000, `tools` turns on code execution, and `container` supplies the presentation expertise. That expertise is the Anthropic-managed PowerPoint Agent Skill, identified as `pptx`. Given an existing Python SDK `client`, the full request is:

```python
response = client.messages.create(
    model="claude-opus-5-6",
    max_tokens=16000,
    container={"skills": [{"type": "anthropic", "skill_id": "pptx", "version": "latest"}]},
    messages=[{"role": "user", "content": "Create a presentation about renewable energy with 5 slides"}],
    tools=[{"type": "code_execution_20260521", "name": "code_execution"}],
)
```